**So if I've understood, PDF Tools gives me Markdown for digital PDFs and images for scanned ones?**

That is right, within limits. PDF Tools, the Claude marketplace plugin, converts supported born-digital page ranges (pages created digitally rather than scanned) to deterministic Markdown, using the tool `convert_pdf_to_markdown`. The conversion comes with explicit coverage gaps, so what it did not cover is stated. For scanned or image-heavy documents, the plugin renders full pages or bounded regions to PNG so that host or model vision can examine them. Those renders are raster images, not text recognized by OCR (optical character recognition).